A chat backend whose only job is to call `POST /v1/messages` on Claude Models on Google Cloud (Anthropic managed) needs an identity with permission to send messages. The read-only predefined IAM role, `roles/claude.viewer`, falls short, and `roles/claude.admin` works but brings permissions checked on the Anthropic organization as well. The smallest predefined role that fits is `roles/claude.user`, and the permission inside it that authorizes the call is `messages.create`.